x-content-generator is a skill included in X Content Intelligence, a plugin in the Claude marketplace. It generates X (Twitter) content based on community insights and trends. Its description says to use it when the user asks to "write a tweet", "create X content", "generate posts for X" or "draft a thread", among other phrasings.